A screenwriting assistant generates whole scenes on `claude-opus-5-5` and `claude-opus-4-8`, and its developer is puzzled that the Claude workspace's caps mention requests and input but say nothing about output. Anthropic's example for the Rate Limits API workspace endpoint, `/v1/organizations/workspaces/{workspace_id}/rate_limits`, shows the same pattern. The groups labeled "Claude Opus 5.5" and "Claude Opus 4.x" each carry two overrides: `requests_per_minute` at 1000, with `org_limit` 4000, and `input_tokens_per_minute` at 500000, with `org_limit` 10000000. `org_limit` is the organization's value for the same limiter.

`output_tokens_per_minute` appears in neither group. Since the default response lists overrides only, its absence means that the workspace inherits the organization's output value. These figures are illustrative; the developer can see the real inherited output limit by repeating the call, with Admin API credentials, using `include_inherited=true`.